The Claude Files API follows a create-once, use-many-times approach. A developer uploads a file a single time to Anthropic's secure storage, and the upload returns a unique identifier called a `file_id`. Later Claude API requests cite that `file_id` wherever the file is needed, so the content does not have to be uploaded again with each request.